**Inline quoting when asking for a case label**

Inline quoting is the practice of copying the relevant lines of an eval case straight into the question when a reviewer must label or classify it. It applies while the inputs for a Claude-powered app's eval are under review. A question that only points to "case 17" sends the reviewer hunting for it. A question that contains the lines, for example "The user writes 'cancel it, and refund last month too.' Is this billing or cancellation?", can be answered on the spot.